The zero data retention (ZDR) test request shows whether access is on for the Claude API, Claude Platform on AWS, or Claude Models on Google Cloud (Anthropic managed). Send one request through the workspace for your eligible customers to a model that your terms cover. Until access is on, it returns a `404` or the `400` error for model-specific data retention requirements. Don't turn on 30-day retention in that workspace to clear the error. Contact your Anthropic account team if the error continues or the workspace has standard retention.